**After a compaction limit error, my primary thread shows `running` with zero progress. Should I wait it out or poke it?**

Send something. In a Claude Managed Agents session with async tools (beta), the server can pause scripts when the agent has a lot of unread output, even after a stop other than the budget. Unless a call waits on you, the primary thread then stays `running` until it gets a message or an interrupt from you. Leave it for a few hours and the server sends a `session.error` event, and the thread goes idle with `retries_exhausted`. One stop differs: after an `exhausted` error (`retry_status` type `exhausted`) from outside a model request, the server ends the paused scripts.